Compliance Access Keys and Admin API keys are the two key types for reading Access Transparency events, the `anthropic_access` records of Anthropic personnel viewing your data. After you set up the Compliance API, create either one with the ability to read the Activity Feed. Claude Platform on AWS is the exception to this procedure. There you don't use a Compliance API key, and every request is signed with your AWS credentials.